**Listing and changing flow entry points in Zoom Contact Center**

When no particular flow is named, entry points in the Zoom Contact Center API are listed with `GET /contact_center/flows_entry_points`, the operation `ListentryPoints`. For a specific flow, the flow's ID goes into `/contact_center/flows/{flowId}/entry_points`. Adding entry points there is a POST called `AddFlowEntryPoints`, removing them is a DELETE called `RemoveFlowEntryPoints`, and viewing them is a GET called `ListFlowEntryPoints`. The Zoom plugin in Anthropic's knowledge-work-plugins repository files all four under the Flows tag.